Keisha handles cloud cost allocation and has to match each Amazon bucket linked to her company's Anthropic organization with the account that owns it. She asks an engineer where Terraform exposes that detail.

It sits in `provider_config`, a read-only attribute on each item of the `anthropic_beta_external_storages` data source in the Anthropic Terraform provider (public beta). That attribute has two nested blocks, `aws` and `gcp`. The `aws` block has three strings: `account_id`, the 12-digit ID of the AWS account that owns the bucket; `bucket_name`, the bucket's name without `s3://`; and `region`, the bucket's AWS region.

For an item `s` describing an AWS bucket, the engineer reads:

```hcl
s.provider_config.aws.account_id
s.provider_config.aws.bucket_name
s.provider_config.aws.region
```

Because the name comes without `s3://`, Keisha adds the prefix herself wherever her report shows a full address.